**How many cells a staircase walk tests**

The staircase walk is a monotone path through a grid of Claude model tiers (rows) and effort notches (columns). It begins at the top-left corner and traces the boundary of the region whose cells clear a pre-registered quality floor. Doing so takes roughly (tiers + effort notches) cells, compared with (tiers × effort notches) for the whole grid. The cells left untested are those in the expensive corner.